**Service account (Claude API)**

A service account in the Claude API is a named non-human identity within the caller's organization. It carries a name, such as `ci-deploy-bot`, and an ID that starts with `svac_`. The beta API represents it as a `BetaServiceAccount` object. One can be retrieved by ID with `GET /v1/organizations/service_accounts/{service_account_id}`, which takes an OAuth access token with the `org:admin` scope and does not take Admin API keys.